**I've always understood that Claude's tool results have to be valid JSON, which is why bad input gets wrapped. Correct?**

The premise is off. The `content` of a `tool_result` block on the Claude Messages API does not have to be JSON. The wrapper exists for two other reasons. When fine-grained tool streaming (`eager_input_streaming` set to `true`) hands you input that won't parse, putting the raw string under one key, as in `{"INVALID_JSON": "<the unparseable input you received>"}`, makes it unambiguous to Claude that you received invalid JSON. It also preserves the original input so that you can debug it. Serialize the wrapper to a string with a JSON library and set `is_error` to `true`. None of this applies to a strict tool call whose block stays open, which you leave out of the next request.